The QSS reference (`skills/rest-api/references/qss.md`) in the partner-built Zoom plugin for Claude lists the methods, paths and operation IDs of the Zoom QSS API but includes no scope names in its endpoint tables. It notes that Zoom defines scope names per operation and frequently uses granular scope names. For that reason, it tells developers to check the Zoom API Hub operation page for the exact scopes before implementation.